**With the `"default"` refusal fallback, who picks the replacement model, and do I have to send a second request?**

You send one request, and you name no model. In the `"default"` form (`Fallbacks = new Default()` plus `Betas = ["server-side-fallback-2026-07-01"]` on `client.Beta.Messages` in the Anthropic C# SDK), the outcome depends on the category of the decline. If that category has a recommended fallback, the recommended model re-serves the request inside the same API call. If it has none, the refusal stands, so your code can still receive `StopReason == "refusal"`.

This beta applies to `claude-fable-5-2`, `claude-fable-5-1`, `claude-opus-5-6`, `claude-opus-5-5`, `claude-opus-5`, `claude-sonnet-5-6` and `claude-sonnet-5-5`. It is documented only for the Claude API and Claude Models on Google Cloud (Anthropic managed).